Cleanup logic written for deleted vaults in Claude Managed Agents does not carry over to deleted memory stores. For a vault, a handler can act item by item, because `vault_credential.deleted` fires for every credential alongside `vault.deleted`. For a memory store, no item-level notice comes, even though its memories and versions are deleted too. In both cases the resource is gone and cannot be fetched. The single signal for the store and everything in it is `memory_store.deleted`.